A refused request, meaning a Claude API request that a safety classifier declined with `stop_reason` set to `refusal`, counts against your rate limits. Billing has no effect on this rule. Refusals that are billed, such as those that come partway through a response, and refusals that aren't billed are both counted toward the limits.